**Five mistaken assumptions about running Claude on Microsoft Foundry**

Each claim below sounds plausible and is wrong for Claude in Microsoft Foundry.

**"We should top up our CCU balance before launch."** Claude Consumption Units (CCUs) are the unit in which usage is denominated. They are not prepaid credits, so no balance exists to top up, and there is no commitment either.

**"The invoice comes from outside Azure."** Billing goes through the Azure Marketplace. Consumption is metered every hour and shows up on the Azure bill monthly in arrears.

**"Response headers tell us how many tokens remain."** Foundry leaves out Anthropic's standard rate limit headers. None of these nine is included:

| Family | Headers |
| --- | --- |
| `anthropic-ratelimit-tokens-` | `limit`, `remaining`, `reset` |
| `anthropic-ratelimit-input-tokens-` | `limit`, `remaining`, `reset` |
| `anthropic-ratelimit-output-tokens-` | `limit`, `remaining`, `reset` |

Azure's monitoring tools are the way to manage rate limiting on Foundry.

**"A week of logs meets the recommendation."** Anthropic advises logging activity over a rolling window of 30 days or more, so that you can understand usage patterns and investigate potential issues.

**"Changing the hosting option always means a new URL and new credentials."** Foundry offers two hosting options, Hosted on Azure and Hosted on Anthropic, and moving between them involves a new deployment. Where that deployment is created decides the rest. Inside the same Foundry resource, the endpoint URL and authentication do not change. Only a new resource requires updating the application's endpoint and credentials.